**Windowed loading of a long transcript, oldest first**

Very long agent conversations can be shown in pieces, for example the most recent 50 messages on open, with earlier ones fetched during upward scrolling. Keep the direction in mind: offsets count from the oldest message, so the first page holds the opening of the conversation and not its latest turns. In the Python Claude Agent SDK from v0.1.51, the windowing comes from the `limit` and `offset` arguments of `get_session_messages()`.

```python
from claude_agent_sdk import get_session_messages

project_dir = "/path/to/project"
page_0 = get_session_messages(session_id, directory=project_dir, limit=50, offset=0)
page_1 = get_session_messages(session_id, directory=project_dir, limit=50, offset=50)
```